Fixing one broken shipping-rate calculation takes a florist marketplace's coding agent many back-and-forth rounds. Claude Fable 5.1 opens the rate module, waits, opens the config file, waits, then opens the test file, even though none of those reads depended on another. The final fix is correct.

This is a known behavior of Claude Fable 5.1 in coding and computer-use loops such as custom coding agents, bash-and-editor harnesses and computer use. When the next independent tool calls are only implied by the task, not explicitly requested, the model might issue one per turn. Answer quality isn't affected. Each additional turn, however, costs tokens, a round trip and wall-clock time.

The developer can address it by ending the current request with: "First privately list what you need next; then request every item that doesn't depend on another's result in this one response."